`The gateway's TLS certificate changed during sign-in` ends a Claude for Government sign-in from the Claude Code command-line tool (early access). The likely cause is that the agency's TLS inspection presented a different certificate later in the same sign-in. Have every inspecting appliance present the same certificate for the gateway's host on every connection, then have the user sign in again.